**What does `status.removal_started` tell me, and when should I be reading it?**

Read it right after the first Admin API delete on a `draining` bucket. In Enterprise Frontier Safeguards (EFS, in beta), that first call to delete a customer-owned S3 bucket's External Storage (Anthropic's record of the bucket) returns a 400 error with `external_storage_in_use`. Get the External Storage and check the flag:

- `false`: the error's message explains what to do, so follow it.
- `true`: the removal can no longer be undone. Send the delete again every few minutes until it succeeds, which can take about 30 minutes.

A delete that's still refused after an hour calls for contacting your Anthropic account team. Keep the bucket and Anthropic's access until the delete finishes.